**`evaluated_permission` on `agent.custom_tool_use`**

`evaluated_permission` is the field of a Claude Managed Agents `agent.custom_tool_use` event that determines how a streaming loop handles the call. Its cases are `allow`, `ask` and `deny`. The same event names the tool in `name` and supplies its arguments in `input`. A loop on the Anthropic Python SDK's beta sessions stream branches on the field:

```python
match event.evaluated_permission:
    case "allow":
        ...  # run the tool, send the result
    case "ask":
        ...  # send a confirmation; run the tool only if approved
# on deny, do nothing
```